**Q: Claude Code keeps pausing for approval while I'm away from my desk. Can I approve things from my phone?**

Yes, through permission relay, a feature of Claude Code channels. A channel is an MCP server that pushes outside events into a Claude Code session, and a two-way channel, such as a chat bridge, can also send messages back. When Claude calls a tool that needs approval, the terminal dialog opens and the session waits. A two-way channel that opts in to relay receives the same prompt in parallel and forwards it to your other device. Both prompts stay live: Claude Code applies whichever answer arrives first and closes the other.

Channels are in research preview, and Team and Enterprise organizations must explicitly enable them.